UST FinX is the banking offering of UST, a global digital transformation company. According to the UST case study on claude.com, FinX embeds Claude-powered agents directly into bank operations. The case study lists three uses for those agents: intelligent case handling, servicing automation, and decision support. UST pairs Claude with human approval steps and audit controls in banking, as it does in healthcare and telecom.